**Code review: Git settings for a self-hosted Claude Managed Agents server**

A teammate proposed this change to the settings file of a self-hosted Claude Managed Agents server, describing it as "lets agents push to `agent/` branches and blocks repository skills."

```yaml
git:
  allowed_hostnames:
    - github.com
  allowed_push_refs:
    - refs/heads/agent/
  repository_skills: false
```

**Comment on `allowed_push_refs`.** The scope matches the description. This setting names the branches agents can push to, and an entry ending in `/` includes every branch below it. An agent can push `agent/fix-tests` but cannot push `main`. If we later want agents that only read code, we remove `allowed_push_refs` altogether.

**Comment on force pushes.** Permission to push to a branch includes permission to force push to it, which can erase that branch's history. Nothing in this file prevents that, because only the Git host can block a force push. If any branch under `agent/` matters to us, it needs protection on GitHub.

**Comment on `repository_skills: false`.** The description overstates what this does. Skills are kept in a repository's `.claude/skills` directory, and they let anyone with commit access instruct the agent. With `git.repository_skills` set to `false`, the server stops pointing agents to those skills, but agents remain able to read them. We still need to review who can commit to each repository before attaching it to a session.

**Comment on prompts.** Agents are not told about the `agent/` prefix up front. The server names the allowed branches to an agent only after refusing a push. Our session prompts should state the target branch explicitly.

**Request.** Please correct the description, then apply the change after merging.